**Q:** I like few dependencies, so my plan is to fetch Claude Managed Agents session events with plain `requests` and `timeout=(5, 60)`. Worst case a call dies after about a minute, correct?

**A:** That worst case is wrong. In `requests`, `timeout=(5, 60)` doesn't limit how long the whole call lasts, and neither does `httpx.Timeout(120)` in `httpx`. Both act as per-chunk read timeouts: the clock resets each time a byte arrives. A response that trickles in slowly keeps resetting it, so the call can block forever.

For that reason the Anthropic Python SDK is the preferred way to poll Managed Agents events:

```python
events = client.beta.sessions.events.list(session_id=session.id)
```

If you still write your own poller, add a real deadline by tracking `time.monotonic()` at the loop level or wrapping the call with `asyncio.wait_for()`.